**Authenticating to the Service Accounts endpoints of the Claude API**

The Claude API groups its operations on service accounts under the path `/v1/organizations/service_accounts`. Every endpoint in that group has the same authentication requirement: the caller must present an OAuth access token carrying the `org:admin` scope. An Admin API key does not satisfy this requirement, and none of these endpoints accepts one.

A suitable token comes from one of two places. The first is a login command that requests the scope explicitly:

```
ant auth login --scope org:admin
```

The second is a workload identity federation (WIF) rule. Anthropic's documentation for these endpoints links to a guide titled "Manage WIF with the Admin API."

The two operations at the root of the path show how the requirement applies in practice. Sending a POST to the root creates a new service account, and sending a GET to the same path returns the list of service accounts:

```
POST /v1/organizations/service_accounts
GET  /v1/organizations/service_accounts
```

The listing call only reads data, but it is held to the same standard as the creation call. Both need the `org:admin` OAuth token, and both turn away Admin API keys. The rule does not change with the HTTP method or with how deep the path goes.